While cleaning up a server, Bilal, a systems administrator, finds files from last week's Slack conversations with Claude still on the disk. His team hosts the sessions themselves and has been reusing the same container for all of them.

This is a known risk of shared containers in a Claude Tag self-hosted environment. They leave behind session transcripts and Claude Tag memory (the facts Claude saves while working), including memory from private channels and group DMs. A later session on the same container or disk can read and change them. To prevent this, Anthropic strongly recommends one fresh container or VM per session. Bilal should run each runner process in a fresh container or VM that's destroyed when the process exits, with `--capacity 1` and the default `--drain-grace-sec 0`, and stop reusing a filesystem between runner restarts.